Endpoint specs, request and response details, and structured documentation with code samples are all part of Mastercard's full API catalog as AI agents can reach it live. The claim of live access comes from a listing in the Claude marketplace. The server that the listing describes, and that provides this access, is the Mastercard Developers plugin.